`client.skills.list()` in the Claude Python SDK returns all Agent Skills available to your workspace, covering Anthropic's pre-built Skills as well as the custom Skills you uploaded. Each item exposes `id`, `display_name` and `source.type`. The `source` parameter filters the results by skill type.

```python
client = anthropic.Anthropic()

# List all Skills
for skill in client.skills.list():
    print(f"{skill.id}: {skill.display_name} (source: {skill.source.type})")

# List only custom Skills
custom_skills = client.skills.list(source="custom")
```